**Q: I've done a few small Rust projects but nothing with MCP. What should I already know before following the Rust track of the MCP weather server tutorial?**

The Rust version of the Model Context Protocol (MCP) "Build an MCP server" tutorial, in the 2026-07-28 revision of the docs, expects familiarity in three areas: the Rust programming language, async/await in Rust, and LLMs like Claude. Earlier MCP experience is not on that list.

Of the three, async/await is worth checking against your past projects, since the weather server depends on `tokio` and `reqwest` and makes its National Weather Service requests from an `async fn`. The finished server exposes the tools `get_alerts` and `get_forecast` and is connected to Claude for Desktop as its host.